**More instructions, looser adherence**

Piling on instructions can weaken how strictly Claude follows them, especially when some contradict each other. Anthropic gave this general warning of diminishing returns in "Steering Claude Code," published June 18, 2026, about one particular Claude Code method. The same article said the method works best for adding domain-specific knowledge, output formatting or specific coding standards. That method is appending the system prompt with the `append-system-prompt` flag.